**How to @-mention a subagent in Claude Code**

An @-mention tells Claude to run a particular subagent, a specialized assistant with its own context window, for one task. You can enter it in two ways.

*With the picker.* Type `@` and choose the subagent from the typeahead list, just as you would choose a file. Then write the request:

```text
@"code-reviewer (agent)" look at the auth changes
```

Subagents from an enabled plugin are listed under their scoped name, which puts the plugin name first: `my-plugin:code-reviewer`. A plugin that organizes its agents into subfolders adds the subfolder, giving a name like `my-plugin:review:security`.

*By hand.* Skip the picker and type `@agent-<name>` for a local subagent. For a plugin subagent, follow `@agent-` with the scoped name:

```text
@agent-code-reviewer look at the auth changes
@agent-my-plugin:code-reviewer look at the auth changes
```

Expect the typeahead to show matching files instead of agents as you type this form. The mention resolves to the agent anyway when you submit.

*What the subagent receives.* Your full message still goes to Claude. Claude then writes the task prompt for the subagent, based on what you asked.

*A different result in Desktop.* In a local Desktop session, typing `@` and selecting a user-level subagent before your first message affects more than one task. The whole session then runs with that subagent's system prompt and tool restrictions.